**Zoom Linux SDK raw video frame: how do I read dimensions and pixel data?**

The class to look at is `YUVRawDataI420`. The Zoom Meeting SDK Linux reference in the partner-built Zoom plugin (anthropics/knowledge-work-plugins) gives it eight methods. `GetStreamWidth()` and `GetStreamHeight()` report the video's width and height, and `GetBufferLen()` reports the total buffer length; all three return `uint32_t`. Pixel data comes through `char*` pointers: `GetYBuffer()`, `GetUBuffer()` and `GetVBuffer()` return the Y, U and V plane buffers, and `GetAlphaBuffer()` returns the alpha channel. `GetRotation()` is the only one that returns an `int`, which is the rotation angle. The reference notes that methods and types may vary by SDK version and treats the SDK headers as authoritative.